**Section 8.3 in the clinical-trial-protocol skill**

Protocol Section 8.3, Adverse Events and Serious Adverse Events, is written during Step 4 ("Clinical Protocol Operations and Statistics") of the clinical-trial-protocol skill in Anthropic's healthcare plugin. The subskill sets a target of about 300 lines and flags one requirement in capitals: "CRITICAL: Generate ALL subsections 8.3.1-8.3.9 with complete regulatory definitions." Claude is therefore told to produce every one of the nine subsections rather than a selection.